**MDM or OS-level policy for Claude Code**

MDM (mobile device management) or OS-level policy delivers Claude Code managed settings as a macOS configuration profile or as a Windows `HKLM` registry value. It is pushed through Jamf, Intune, Group Policy, or a similar tool. Claude Code reads the policy at startup and checks it for changes every 30 minutes. Choose this mechanism when your devices are already managed with MDM or Group Policy.